Which hosts can sandbox code contact by name under `limited` networking in Claude Managed Agents (beta)? The ones you list, and for any kind of request, apart from Go's module services, which are excluded. Because a listed host is open that broadly, the list should be short: what the agent really needs, plus the hosts of MCP servers you run or trust. You supply it through `allowed_hosts` (Java and PHP use `allowedHosts`; C# and Go use `AllowedHosts`).